**So was Anthropic's safety reputation part of why Super Teacher committed to Claude? And was setup quick?**

Yes on both counts, by the account of founder Tim Novikoff in Anthropic's case study. He said, "With Anthropic's strong reputation for AI safety and focus on delivering real value over hype, we decided to go all-in with them." The case study describes the emphasis on safety and performance as crucial because Super Teacher works with young students, where reliability and trust are paramount. On setup, Novikoff noted that "getting started with Claude took us less than a day," and the team was impressed by that speed of implementation.